An agency builds a language-tutoring app that should remember each learner's recurring mistakes between lessons. Quick drills run on `claude-haiku-5-5` and essay feedback on `claude-opus-5-6`, so the team is checking whether one note-keeping approach can serve both before they write it.

The memory tool on Claude Platform fits. It lets Claude store and retrieve files across conversations, with the application running each file operation on storage it controls. The tool is available on every model, so both parts of the app can use it through the Messages API. Its status is stable.

On data handling, the memory tool is eligible for zero data retention, with restrictions that apply to Covered Models, and it is eligible for HIPAA readiness. The applicable endpoint is `/v1/messages` with the `memory` tool. Because memory storage is client-side, the agency controls how long the learners' memory files are retained.